# Decision Guide: What `/revise-claude-md` Records, and Where

At the end of a Claude Code session, the `/revise-claude-md` command from the claude-md-management plugin (in Anthropic's claude-plugins-official repository) has Claude turn lessons from the session into additions to CLAUDE.md, the project's memory file. The command's rules can be read as four questions to put to each candidate note.

**Would it have helped?** Claude begins by asking what context was missing that would have made it more effective. The candidates the command lists are warnings or gotchas encountered, environment and configuration quirks, testing approaches that worked, code style patterns followed, and Bash commands that were used or discovered.

**Is it worth keeping?** Three things are to be avoided: verbose explanations, obvious information, and one-off fixes unlikely to recur. A repair that solved a single problem and will probably not be needed again stays out.

**Can it fit on one line?** The rule is one line per concept. The command gives its reason: "CLAUDE.md is part of the prompt, so brevity matters." Each entry takes this format:

`<command or pattern>` - `<brief description>`

**Who is it for?** Claude picks a destination for every addition.

| File | Audience | Git status |
|---|---|---|
| `CLAUDE.md` | Shared with the team | Checked into git |
| `.claude.local.md` | Personal, local only | Gitignored |

A note that teammates need belongs in `CLAUDE.md`, and a note that concerns only one person belongs in `.claude.local.md`.